**Q: I was poking through our collector and got curious about two things. Can I tell from Cowork events which folders someone gave a task access to? And why does the terminal field say non-interactive when our people are clearly typing into the app?**

Both answers are in the standard attributes of Cowork's OpenTelemetry events (monitoring is offered on Team and Enterprise plans). For folders, read `workspace.host_paths`. It lists the paths of the folders that the user connected to the task, and it is a string array, so parse it as a list and not as one string. The `terminal.type` attribute records the terminal type, and `non-interactive` is its value for Cowork. What you saw is therefore expected, even when a person is typing prompts.